**"Set Appropriate Degrees of Freedom"**

"Set Appropriate Degrees of Freedom" is a core principle of the skill-creator skill in Anthropic's financial-services repository. It says that how specific a skill is should match the fragility and variability of the task. The guide illustrates this by picturing Claude exploring a path. A narrow bridge with cliffs calls for specific guardrails, which corresponds to low freedom, while an open field allows many routes, which corresponds to high freedom.